A 600k-word collection of manuscripts would fit within 1M tokens by the older estimate of about 750k words per 1M tokens, yet it exceeds the newer estimate of roughly 555k words (around 2.5M Unicode characters). The gap comes from the tokenizer. The smaller word count applies to the current Claude tokenizer, which arrived with Claude Opus 4.7, and the larger one applies to Claude models that came before it. Both numbers are approximations.